**Helena by Enrich Labs: An AI Marketer Connected to Claude**

Helena by Enrich Labs is a plugin in the Claude marketplace. Its listing introduces it as "Your AI marketer for paid ads, SEO, email, social, and analytics." The plugin links Claude to an autonomous AI marketing agent, and according to the listing that agent both plans growth marketing and carries it out across connected channels, all from a single chat.

Three of the agent's working areas show how planning and execution fit together.

In paid advertising, Helena analyzes how campaigns perform. It can also launch, manage and optimize campaigns, and the listing attaches a condition to those three actions: Helena takes them when requested. The advertising platforms named are Google Ads, Meta and TikTok Ads.

In SEO, short for search engine optimization, the work begins with keyword research. Helena also produces two kinds of content, blog posts and landing pages, and it can either draft them or publish them.

Analytics looks across the channels instead of at one of them. Helena tracks cross-channel performance and reports on five measures: traffic, leads, conversions, CPA and ROAS. In marketing usage, CPA commonly stands for cost per acquisition and ROAS for return on ad spend.

Because the three areas belong to one agent, a marketer can ask about a Google Ads campaign, a landing page and a conversions report within the same chat.